Only the production workspace got the company's encryption key when a property-management software team rolled it out. Later, a developer wonders whether the secret used to sign their organization-wide event callbacks is protected by that key too.

The answer depends on a different workspace. For organization webhooks (beta) on Claude Platform, customer-managed encryption keys (CMEK) encrypt three fields: the endpoint's name, its description, and its signing secret. They do so only if the organization's Default Workspace uses a key, so the developer should check that workspace, and a key on production alone doesn't meet the condition.

Even with a key on the Default Workspace, every other field stays encrypted with Anthropic's key. That includes the endpoint URL and the event types.